**Easily Confused Pairs: Study Cards for Claude Platform**

**Card 1: MCP versus the MCP connector**

*MCP* is the Model Context Protocol, an open standard for how applications provide context to large language models. Its nickname, a USB-C port for AI applications, comes from offering one unified connection between AI models and varied data sources and tools. Systems that use it get standardized access to external resources and consistent context across interactions.

*The MCP connector* is a feature of the Claude API, available in beta. With it, a developer connects to MCP servers directly from the Messages API and skips building an MCP client. It supports features such as tool calling and opens MCP-compatible tools and services to Claude API users.

*Check:* "Which one is in beta and works through the Messages API?" The connector.

**Card 2: Pretraining versus fine-tuning**

*Pretraining* comes first and uses a large body of unlabeled text. The autoregressive model beneath Claude was pretrained to predict each next word from the document text before it. Models at this stage have no inherent strength in answering questions or following instructions, and steering them often calls for deep prompt engineering skill.

*Fine-tuning* comes afterward. It continues the training of a pretrained model on additional data until the model represents and mimics that dataset's characteristics, which can fit it to a domain, task or style of writing. Together with RLHF (reinforcement learning from human feedback), it refines pretrained models for a wide range of tasks. The data deserves scrutiny, because it can alter both performance and biases.

*Check:* "Which stage gives a model the habits of one chosen dataset?" Fine-tuning.